**`workspace_ids[]` and the default workspace of a Claude Console organization**

`workspace_ids[]` filters results of the beta Usage and Cost Analytics API by workspace, and the default workspace is no special case. In a Claude Console organization it has a `wrkspc_` ID of its own, just as other workspaces do. That ID appears in `workspace_id` on its rows and can be passed to the filter. The legacy Usage and Cost API differed here, reporting `workspace_id: null` for the default workspace.